**Containers as isolation for Claude Code and Agent SDK agents**

A container isolates the agent running inside it by means of Linux namespaces. Each container gets its own view of three things: the filesystem, the process tree, and the network stack. The kernel is the exception, since containers share it with the host. For a Claude Code or Agent SDK deployment, the agent runs inside the container, and how strong the isolation is depends on how the container is set up.